`/law-student:bar-prep-questions` is an exam-preparation command in the law-student plugin of Anthropic's Claude for Legal repository. It gives MBE (Multistate Bar Examination) questions or essay questions, targeted at the student's weak subjects. The plugin also includes `/law-student:exam-forecast`, which works from past exams: it analyzes them in order to forecast the likely emphases.